A developer at a crop-monitoring startup has archived months of signed checkpoints covering Claude Platform access events. She worries that the day Anthropic switches signing keys, her archive will stop verifying or her script will meet a key it has never seen listed.

The Access Transparency transparency log (beta) serves its verification keys in-band. Its verifier keys endpoint on the Compliance API returns the public keys that sign checkpoints, the short documents committing to the log's contents. During a planned key rotation, the new key joins that list before it begins signing, and the earlier keys remain on it. Checkpoints she already holds therefore continue to verify. Her script can read the list from the verifier keys endpoint. To establish that a checkpoint came from Anthropic's log, the signing key should be one listed in Anthropic's published key fingerprints.